The Claude for Nonprofits program offers significantly discounted pricing to qualifying legal aid clinics, public defenders, and nonprofit legal services organizations. Anthropic pointed to the program in its legal industry announcement, where it said it is working with the Free Law Project, the Justice Technology Association, and other legal aid and public service organizations to help make legal services more affordable and available. Its stated reason was that these services are out of reach for many people and small businesses, with the gap widening.